The Scholar Gateway connector is an integration by Wiley for Claude. It gives Claude authenticated access to the most relevant snippets of scientific research papers, so that the material can be used directly within Claude during research work. Scholar Gateway is in Beta, and it depends on Claude's ability to use remote connectors. Because access is authenticated, an individual user signs in with a Wiley account when connecting it, and a Wiley subscription that allows AI access is required.